**What does Steno actually do? I saw it listed as a Claude customer.**

Steno is a small company in the legal industry, based in North America, that provides legal support services to law firms. Anthropic's case study on Steno gives court reporting and remote depositions as examples of those services and says that Steno serves more than 1,200 law firms across the United States. The legal proceedings that Steno supports are captured in transcripts. Those transcripts are the material behind Transcript Genius, the AI-powered transcript analysis platform that Steno built on the Claude Platform with Claude 3 Opus.